For a warehouse operations dashboard, a Go developer wants agent text in one panel, tool activity in another and session status in a badge. All of it comes down one Claude Managed Agents event stream, and he needs a way to tell the kinds apart.

Every item from the stream in the Go SDK's beta API is an `anthropic.BetaManagedAgentsStreamSessionEventsUnion`, one type that stands for any event kind. Its `AsAny()` method yields the concrete event, so a type switch does the routing:

```go
for stream.Next() {
    current := stream.Current()
    switch event := current.AsAny().(type) {
    case anthropic.BetaManagedAgentsAgentMessageEvent:
        for _, block := range event.Content {
            fmt.Print(block.Text)
        }
    case anthropic.BetaManagedAgentsAgentToolUseEvent:
        fmt.Println(event.Name)
    case anthropic.BetaManagedAgentsSessionStatusIdleEvent:
        fmt.Println(event.StopReason.Type)
    case anthropic.BetaManagedAgentsSessionErrorEvent:
        fmt.Println(event.Error.Message)
    case anthropic.BetaManagedAgentsSessionStatusTerminatedEvent:
        fmt.Println("terminated")
    }
}
```

Here `stream` comes from `client.Beta.Sessions.Events.StreamEvents`. Inside each case, `event` has that case's type and its fields, which the dashboard forwards to the matching panel.